An IT administrator is tired of approving every read from the company file server. She adds `Read` to the allow list in Claude Code's settings, then writes a PreToolUse hook (a hook that runs before a tool call) that returns `"allow"`. The prompts keep coming.

In Claude Code v2.1.292 and later, neither approach removes the prompt for a network path, meaning a Windows UNC path such as `\\server\share\file` or a `/net` automount path on macOS and Linux. An allow rule doesn't pre-approve the read, even a rule for the whole tool like `Read`, and a hook's `"allow"` doesn't skip the prompt. Switching to auto mode, where a classifier reviews actions in place of the user, doesn't help either: the prompt comes to her, and the classifier doesn't decide the read.

What works is giving the share a local path, through a mapped drive letter or a mount.